`ambient` is an optional flag that version 0.3.247 of the Claude Agent SDK for TypeScript added to task entries. It can appear in `task_started`, `task_notification` and `background_tasks_changed`. The flag exists so that a host, meaning the application built on the SDK, can exclude housekeeping tasks from the activity indicators it shows.